A helpdesk agent mostly reads tickets, but one tool occasionally demands more access than the stored credential's scope gives, and the MCP server answers with an `insufficient_scope` error. The developer is tempted to widen the credential permanently.

On a self-hosted Claude Managed Agents server that uses workload authorization grants (access tokens obtained from an OAuth authorization server), there is a field for such requests. In an entry of the file-only `agent_identity.wag.authorization_servers` list, the optional `allowed_step_up_scopes` names the values beyond the credential's scope that an MCP server may request with that error.

```yaml
agent_identity:
  wag:
    authorization_servers:
      - issuer: https://auth.example.com
        urls:
          - https://mcp.example.com/tickets
        allowed_step_up_scopes:
          - tickets.write
```

Weigh each value before listing it. If the authorization server allows it, any MCP server under this entry can add the listed values to any agent's token, and no person approves that. The field has no default.